Claude Platform on AWS defines six webhook actions in AWS IAM under the `aws-external-anthropic` prefix, and each one authorizes a single route:

| Action | Route |
| --- | --- |
| `CreateWebhook` | `POST /v1/webhooks` |
| `GetWebhook` | `GET /v1/webhooks/{id}` |
| `ListWebhooks` | `GET /v1/webhooks` |
| `UpdateWebhook` | `POST /v1/webhooks/{id}` |
| `DeleteWebhook` | `DELETE /v1/webhooks/{id}` |
| `RotateWebhookSecret` | `POST /v1/webhooks/{id}/regenerate_signing_secret` |

The route for regenerating a signing secret has its own action and is not part of `UpdateWebhook`.